**Default model** is a setting on a self-managed seat tier, a tier that a Claude for government organization creates itself. It sets the model that new chats, tasks, and Code sessions in Claude Desktop start on. The value is chosen from the tier's allowed models. It applies to users who haven't picked a model or effort level in the model picker.